**How do I get zero thinking out of Claude Sonnet 5? We kept it off on Claude Sonnet 4.6 and want parity.**

Say so explicitly in the Claude API request:

```text
thinking: {type: "disabled"}
```

That turns thinking off entirely. Leaving the field out won't do it, since Claude Sonnet 5 runs adaptive thinking by default.

Before you lock that in, test the alternative. For teams that used Claude Sonnet 4.6 with thinking off, the suggested path on Claude Sonnet 5 is to try thinking on at a lower effort level. Effort is the parameter that trades capability for speed and cost, and it defaults to `high`, with `medium` and `low` below that. Run both configurations on your workload and compare the results.